Data residency controls on Claude Platform replace the legacy global routing opt-out with two mechanisms. Per-request control is the `inference_geo` parameter, which takes `"us"` or `"global"` on each API call to Claude 4.6 and later models. Workspace controls are the `default_inference_geo` and `allowed_inference_geos` settings in the Claude Console, which enforce a geo policy across all keys in a workspace. The old opt-out worked at the organization level and restricted all requests to US-based infrastructure.